**Q: Our alerts channel is honestly a firehose of warnings and deploy notices, with a real page now and then. Should I leave Claude Tag's automatic replies off there?**

You can turn them on, but give Claude some direction. With proactive replies on (the Respond automatically setting), Claude Tag looks at every new post in the channel. That suits a channel where each new message is an alert that someone would investigate anyway. It still works in noisier places like a busy feed of warnings or deploy notices. For a channel like yours, send Claude a message that specifies which types of posts it should look into and which to ignore, for instance investigating paging alerts and ignoring deploy notices.